Moving an administration script from a Claude Console (Claude Platform) organization to a Claude Enterprise (claude.ai) organization means dropping any calls that deal with workspaces, API keys or rate limits, since the Claude Admin API offers those endpoints to Claude Console organizations only. Calls that concern the IP allowlist have a counterpart on both sides: the IP allowlist endpoints are available to Console and Enterprise organizations alike, with beta status in each.